**Extended thinking default in Managed Agents**

Extended thinking is enabled by default in Claude Managed Agents sessions, as one of the built-in session features. Its visible trace in the session's event stream is the `agent.thinking` event. That event is a progress signal only: it indicates that thinking is under way, and it holds no thinking content. Code that consumes the stream can react to the event's arrival but has no reasoning text to extract from it.